**Workflow prompts: fields to expect and text not to parse**

The workflow prompt is the opening `agent.thread_message_received` event on every thread of a workflow run in Claude Managed Agents (beta). A workflow is a program authored by the primary thread's agent and run by the server, and the workflow writes this prompt. On the event, `from_session_thread_id` holds the primary thread's ID, while the API leaves `from_agent_name` unset. The wording of the prompt carries no guarantee from the API, so client code should not parse it.